# Troubleshooting: archiving a federation issuer in the Claude API

This entry covers `POST /v1/organizations/federation_issuers/{federation_issuer_id}/archive`, the beta endpoint that archives a federation issuer (an external OIDC identity provider that the organization has registered as trusted).

**The request comes back with HTTP 400.** Check whether a federation rule still uses the issuer. The endpoint rejects the archive with 400 whenever a live rule, meaning one that is not archived, references it. Repointing the rule is not a fix, as the issuer of an existing rule is fixed. Archive those rules first, or recreate them against a different issuer, and retry once no live rule references this one.

**The credential works for other admin tasks but not here.** Confirm what kind of credential it is. Admin API keys are not accepted by this endpoint. It requires an OAuth access token whose scope is `org:admin`, and such a token comes either from running `ant auth login --scope org:admin` or from a workload identity federation rule.

**The response is HTTP 403.** Read `error.details.error_code` in the response body. The endpoint can return the code `sandbox_egress_restricted` with status 403. The general HTTP errors that any Claude API method can return also remain possible, so inspect the code before settling on a cause.

**It is unclear whether an earlier attempt went through.** Send the same request again. Archiving is idempotent, so a repeat call on an issuer that is already archived returns the issuer.

**`archived_at` is older than the latest call.** This is expected. Re-archiving does not reset the timestamp, and the response keeps the original `archived_at` value from the time the issuer was first archived.